With programmatic tool calling on the Claude API, data filtering means that Claude's script processes a tool's raw output inside the code execution container and prints only the useful part, so less data reaches the model's context window. Code execution tool version `code_execution_20260120` or later is required. The Python below calls a custom `fetch_logs` tool, keeps the lines that contain "ERROR", and outputs their count plus the last 10 of them:

```python
server_id = "srv-01"
log_text = await fetch_logs({"server_id": server_id})
errors = [line for line in log_text.splitlines() if "ERROR" in line]
print(f"Found {len(errors)} errors")
for error in errors[-10:]:  # Only return last 10 errors
    print(error)
```